# How to Pause and Continue a Long Turn in the Beta Messages API

A long request to the beta Messages API (`POST /v1/messages`) can reach a limit before Claude finishes its turn. The `resumption` parameter pauses the turn at that limit so that a later request can continue it.

**Step 1: Enable resumption.** The default is `{"type": "disabled"}`, which ends the response at a limit and returns no token. Send `{"type": "enabled"}` instead.

**Step 2: Choose a server timeout.** `server_timeout_minutes` is the number of minutes that the server works on the request. It takes an integer from 15 to 60 and defaults to 60. Treat it as an upper bound, because it is not precise. A client that enables `resumption` can set its own timeout to the same value.

```json
{
  "resumption": {"type": "enabled"},
  "server_timeout_minutes": 30
}
```

**Step 3: Read the response.** When the response stops at `max_tokens`, the server timeout, `pause_turn` or a refusal, any incomplete block is left out of `content`. Check `stop_details.resumption`, which says whether a token continues the turn.

**Step 4: Send the token back.** Put the token from the response being continued into the next request:

```json
{
  "resumption": {
    "type": "enabled",
    "token": "<token from stop_details.resumption>"
  }
}
```

After a refusal, the token is for another model.

**Step 5: Keep handling timeout errors.** Without resumption, a request still running at the timeout ends in a `timeout_error`. With resumption enabled, it ends with `stop_reason: "server_timeout"` instead, but there are two exceptions: the request has no new output, or the server cannot stop it cleanly.